Context windows for Claude on Amazon Bedrock's `bedrock-runtime` come in two sizes, split by model. The smaller size, 200k tokens, covers Claude Haiku 4.5, Claude Sonnet 4.5, Claude Opus 4.1, and Claude Opus 4.5. The larger size, 1M tokens, covers Claude 4.6 and every later model on that endpoint.